**Q: Am I right that the ip-legal portfolio audit shows patents nearing expiry even when there's no fee left to pay?**

You are. `/ip-legal:portfolio --audit`, in Anthropic's claude-for-legal repository, lists patents expiring in the next 24 months even when no maintenance deadline applies. The skill's reasoning is that the business may want to know for product planning, continuation strategy or a licensing window.

The audit also runs a check on unwatched trademarks. It looks for registered marks that are missing from the watch list in the Brand protection part of the plugin's CLAUDE.md and flags each one as a gap. The attorney decides whether to add the mark to the list.